**Q: I'd sooner skip installers and put the files in place myself. How do I add the MCP App-building skill to my coding agent by hand?**

Manual installation of the `create-mcp-app` skill takes two steps. First, clone the ext-apps repository:

```bash
git clone https://github.com/modelcontextprotocol/ext-apps.git
```

Second, copy the folder `ext-apps/plugins/mcp-apps/skills/create-mcp-app` into your AI coding agent's skills directory. That directory depends on the agent. On macOS and Linux, for example, Claude Code uses `~/.claude/skills/` and Cursor uses `~/.cursor/skills/`. Other agents have their own locations, so check your agent's documentation if you don't know yours. With the folder in place, the agent can load the skill's instructions when you ask for an MCP App, an interactive UI application for the Model Context Protocol.